**Q: Where do pharmacy logistics go in a protocol drafted with Anthropic's clinical-trial-protocol skill?**

They go in Section 6.3, "Preparation/Handling/Storage/Accountability", which has a target of 100 lines. In this skill from the anthropics/healthcare repository, Section 6.3 has six parts: acquisition, storage requirements, preparation instructions, handling precautions, dispensing and accountability, and expiration and stability.

Acquisition, the first part, describes how the study product reaches the site. Claude is told to state how the intervention is obtained, whether the sponsor provides it, it comes from a commercial source, or the pharmacy procures it. The same part covers shipping, including temperature control and special handling, and the pharmacy procedures for verifying receipt.